**The paths come from Claude, so do I really need to check them in my memory tool handler?**

Yes, every path in every command. The memory tool is client-side, meaning Claude requests file operations and your handler, the application code that runs them, touches the real storage. A malicious path can escape the `/memories` directory:

```text
/memories/../../secrets.env
```

This path begins with `/memories`, yet its `../` segments climb out of that directory and reach a file elsewhere. That is a directory traversal attack, and your implementation must validate paths to prevent it.

Checking only writes isn't enough. Validation applies to `view`, `create`, `str_replace`, `insert`, `delete` and `rename` alike, and `rename` carries two paths to check: `old_path` and `new_path`.